# Timeline of a Zoom Bot That Joins and Records Automatically

The partner-built Zoom plugin in anthropics/knowledge-work-plugins gives a chain of skills for a bot that joins and records a meeting without manual steps. Laid alongside the plugin's C++ Meeting SDK patterns, a run looks like this.

**Before the meeting.** The zoom-rest-api skill fetches the meeting's metadata and mints the OBF or ZAK token, which the bot supplies when joining.

**At authentication.** The bot creates a token of type "JWT", valid for 24 hours from issue, with `appKey` and `tokenExp` payload claims and an HS256 signature made with the secret. It hands that token to the SDK and waits for `onAuthenticationReturn`.

```cpp
ctx.jwt_token = m_jwt;          // ctx is an AuthContext
m_authService->SDKAuth(ctx);
```

**At join.** Through meeting-sdk/linux, the bot enters as a visible participant. Its `JoinParam` has `userType = SDK_UT_WITHOUT_LOGIN`, and the `JoinParam4WithoutLogin` fields hold `meetingNumber`, `userName` and `psw`. It sets `isVideoOff = true`, since bots seldom need video, and `isAudioOff = false`, since transcription needs audio.

```cpp
err = m_meetingService->Join(joinParam);
```

**Once inside.** `onMeetingStatusChanged` does nothing until the status reaches `MEETING_STATUS_INMEETING`. It then obtains the controller from `GetMeetingRecordingController()`, confirms that `CanStartRawRecording()` returns `SDKERR_SUCCESS`, and calls `StartRawRecording()`. An unavailable controller, a refused permission or a failed start each raises an error.

**During the meeting.** Audio and video delegates are subscribed, and the bot writes PCM/YUV data or forwards it to a downstream pipeline.

**Afterward, optionally.** zoom-webhooks receives `recording.completed`, working with zoom-rest-api to download the Zoom-managed cloud recording assets.